**Q: I'm writing my first Claude Code plugin on a Mac and want teammates on other machines to be able to use it. What should I do so it doesn't break for them?**

The plugin-structure skill, part of the plugin-dev plugin in Anthropic's claude-plugins-official repository, lists four portability practices. First, always build paths inside the plugin from the `${CLAUDE_PLUGIN_ROOT}` environment variable and never hardcode them:

```json
{
  "command": "bash ${CLAUDE_PLUGIN_ROOT}/scripts/run.sh"
}
```

Second, test on multiple systems: macOS, Linux and Windows. Third, document dependencies by listing the tools your plugin requires and their versions. Fourth, avoid system-specific features and stick to portable bash and Python constructs. The variable matters because plugins install in different locations depending on installation method, operating system conventions and user preferences.